Privacy concerns rule out one class of software for sensitive student data: standard AI tools that improve by learning from user interactions. That view explains why security weighed so heavily when the education company Panorama picked an AI model and settled on Claude. The reasoning was given in Anthropic's Panorama case study by John Kennedy, who was founder and CEO of Mesa, which Panorama acquired in 2023.